A lookup that finds nothing can still give Claude Sonnet 5.5 something to read. When a requested city is missing from the data, the Python function answers with `{"error": f"No weather data available for {location}"}`. When a topic fits no news category, the answer is `{"headlines": ["No news available for this topic"]}`. Both values go back over the Claude API as ordinary tool results. These fallbacks belong to the mock `weather` and `news` tools, respectively, in the Claude Cookbook example of extended thinking with tool use.